Data that Claude stored before an organization's own encryption key took effect stays outside that key's protection. What matters is the time of writing: only data written once the key is in effect can be covered. This limit applies to customer-managed encryption keys (CMEK), the feature in which Anthropic encrypts certain data at rest with a key from the customer's AWS KMS, Google Cloud KMS, or Azure Key Vault.